`TURNS_BETWEEN_REFRESHERS` controls how often a refresher is repeated in Anthropic's Python example of an orchestration mode, a Claude API session switch for default fan-out to parallel subagents. The refresher, `MODE_REFRESH`, is a single line re-sent only after several user turns. The other two reminders are one-time events: `MODE_ENTER`, the full text, goes out when the mode turns on, and `MODE_EXIT` goes out when it turns off. All three are mid-conversation system messages, which need a supporting model and platform.

```python
TURNS_BETWEEN_REFRESHERS = 10
```